Anthropic's suggested starting point for governing a Claude Code rollout in a large organization has three parts: a defined set of approved skills, required code review processes, and limited initial access. Skills are packaged instructions for specific task types. The organization then expands from that base as confidence builds. Anthropic gives this advice in its May 14, 2026 article "How Claude Code works in large codebases" as a way to address governance questions early.